A customer-success lead asks whether her staff get to look over what Claude is about to post when it has drawn on their own connected tools. Her administrator has been answering from memory and wants a record of how each agent started out.

For Claude Tag tasks that use a member's personal connectors, this is shown by `delegation_result_policy`, a field on the `ccr_agent_created` activity that the Claude API's compliance activity feed (`GET /v1/compliance/activities`) records when a Claude Code agent is created. It says whether members review results before Claude posts them. With "choice", each member chooses. With "review", members review every result. With "direct", reviewing every result is not offered.

The policy takes effect only on the Enterprise plan. The field is omitted when the agent has no value of its own, so the administrator should not read its absence as any of the three values.